Priya maintains a mobile app, and Claude Code is holding her task until her claude.ai usage limit resets. She thinks of an extra instruction and wonders whether typing it now would ruin the countdown. She also considers closing the terminal and reopening the conversation later.

Both actions end the wait in Claude Code's automatic continue feature (v2.1.234 or later), which resumes a task after a limit resets, but they end it differently. If Priya sends a prompt, Claude Code sends that prompt instead of waiting. Should the prompt hit the limit too, it stays in the conversation and Claude Code starts the wait again.

Exiting Claude Code ends the wait without continuing the task, and the wait doesn't restart when she resumes the session. To have the task continue by itself at the reset, she keeps the session open.